**`/loop` in Claude Code**

`/loop [interval] [prompt]` is a bundled skill in Claude Code that runs a prompt repeatedly while the session stays open. Its alias is `/proactive`. The interval comes first and the prompt follows it:

```
/loop 5m check if the deploy finished
```

In this example, `5m` is the interval and the rest of the line is the prompt that Claude runs again and again. Both arguments are optional.